**`org:admin` scope and service account roles**

`org:admin` is a token scope mentioned in the description of `organization_role`, the attribute that gives a service account's org-level role in the Anthropic Terraform provider's `anthropic_service_accounts` data source. That description states that a token with `org:admin` scope can do only what the service account's roles allow. It adds that rules granting `org:admin` are managed in the Console.